Every time Mei opens Claude Code, her plugin's background script that polls the database migration log starts up, even on days when she only edits front-end styles. She wants it to wait until someone begins a migration.

The script is a plugin monitor, a background command declared under `experimental.monitors`, and its optional `when` field decides the starting moment. Mei left the field out, so she got the default, `"always"`, which starts the monitor at session start and on plugin reload. The other form, `"on-skill-invoke:<skill>"`, holds the monitor back until the first time the named skill runs. Her plugin has a `migrate` skill, so the entry becomes:

```json
{
  "name": "migration-log",
  "command": "\"${CLAUDE_PLUGIN_ROOT}\"/scripts/poll-migrations.sh",
  "description": "Migration log changes",
  "when": "on-skill-invoke:migrate"
}
```

With that change, Claude Code starts the monitor when `migrate` first runs.